The claim flow for subscriber API credits, the monthly Claude API credits included with Max, Ultra, and Team plans, begins in the billing settings on claude.ai. Max and Ultra subscribers open **Settings > Billing**, and Team plans use **Organization settings > Billing**. Under **API credits**, the claimant selects the Claude Console organization that should receive the credits. Linking that organization is also how the program terms (https://www.anthropic.com/legal/credit-terms) are accepted. The claimant can't change the linked organization afterward without contacting support.